`lookup` is a component of the Middesk plugin for Claude. Its job is to find businesses in the user's Middesk account and report on them. A search can use a name, a tag, or an external ID. Once it is clear which business the user means, `lookup` gives full detail on that one, including its status, addresses, formation and review.